An operations analyst opens the output folder after a morning run, finds two files she does not recognise, and asks whether Claude should be quoting them in its daily reply.

It should not. In the morning-plant-pulse skill of Anthropic's Claude for Manufacturing plugin, the compute engine `pulse_compute.py` writes `periods.json` and `figures-short-page.csv` for the short Operations page, which `short-page.md` describes. Their reader is a script, `../scripts/render_short.py`, and not Claude. The full Operations page needs neither file, and the skill tells Claude not to read them into the reply. The full page is built from other outputs of the same engine: `pulse_model.json`, and `figures.csv`, which has one row per number and serves as that page's figures block.